Claude Sonnet 4.6 chats were not going to be erased when the model left the model selector on Free, Pro, Max, and Ultra plans on December 8, 2026. Anthropic's November 24, 2026 changelog entry put it in three words: "Nothing is deleted." Starting that day, the entry said, Sonnet 4.6 chats would begin moving to Claude Sonnet 5.5 or to the user's default model as the user continued them. Anthropic added that some would not switch on their own.